Someone budgeting for a bus-timetable assistant on the Claude API notices that one prompt version is listed at `$0` and proposes shipping it as the cheapest. In truth, the run's files lacked what the page's build script needed to work out a cost.

On Claude Platform, a results page beyond `report.html` for an eval hillclimb (a series of scored rounds of changes) carries a cost column for each variant, meaning each version tried. When a cost could not be computed, the entry is "not measured", never `$0`, since a zero reads as a real figure. The fix belongs in the script: where the cost is missing, it prints the words "not measured". No number is typed in by hand either, because every number on the page is computed from the run's files.